A shift supervisor complains every week about a filler that keeps stalling, but the monthly report never mentions it. The report lists machines by lost time, and a compressor that went down for a whole shift sits at the top. The supervisor cannot see why her daily headache is invisible.

The bad actor mode of the breakdown-diagnosis skill in the Claude for Manufacturing plugin explains the effect. It warns that a single ranking hides whichever problem it does not sort by, and that the chronic problem is the one that hides, because "forty six-minute stoppages disappear next to one eight-hour outage." The skill's remedy is to have Claude always rank assets both ways, by total downtime minutes and by failure frequency. In the frequency ranking, a machine like the filler rises to where the manager can see it.